**`Could not load AWS credentials` and `Could not load Google Cloud credentials`**

`API Error: Could not load AWS credentials` and `API Error: Could not load Google Cloud credentials` are Claude Code errors about the machine it runs on. The first means the AWS credential provider chain yielded no usable credentials. The second means the same for your Google application default credentials. In both cases, no request reached your cloud provider. This wording dates from v2.1.267.

```text
API Error: Could not load AWS credentials · Could not load credentials from any providers. Check or refresh your AWS credentials and try again.
```